**Security is changing our SSO mode next month. Will my nightly member report survive?**

*It only pulls data from our Claude Enterprise organization through the Admin API. I also have an on-call script that ends a user's sessions.*

Both jobs will keep running. Read requests work no matter how single sign-on (SSO) is configured, so a Python SDK lookup like this one behaves the same after the change:

```python
client = anthropic.Anthropic()

users = client.organization.users.list(email="departing@example.com")

for user in users:
    print(f"{user.id}: {user.email} ({user.role})")
```

Signing a member out everywhere (`POST /v1/organizations/users/{user_id}/sign_out`, in beta) also works in every SSO mode. The calls to recheck are invite creation, role updates and member removals, which return 400 when the identity provider controls provisioning, roles or membership respectively.